**The `anthropic.com/role: sandbox` label and cluster DNS policies**

`anthropic.com/role: sandbox` labels the sandbox pods of self-hosted Claude Managed Agents on Kubernetes, the pods where an agent's shell and file tools run. When `egress.mode` is `closed` or `gateway`, exclude pods with this label from every network policy that grants cluster DNS to all pods. Such a policy covers the sandboxes as well, which lets them send data out inside DNS lookups.